"Usage API" is the name for the `/v1/organizations/usage_report/messages` endpoint within Claude Platform's legacy Usage and Cost API. It reports token consumption across an organization, with breakdowns by model, workspace and service tier. The tokens it measures are uncached input, cached input, cache creation and output, and it also tracks server-side tools such as web search. Claude Console organizations can call it, while Claude Enterprise organizations cannot. For new integrations, the Usage and Cost Analytics API (beta) is the recommended choice.